Orientation and expertise are kept in different places in the context that Brendan MacLean built for using Claude Code on Skyline, the MacCoss Lab's protein analysis software. Expertise goes into skills, an open format that gives agents capabilities and expertise. Orientation, meaning environment setup and pointers to the relevant documentation, is the "lay of the land," and it belongs to the `CLAUDE.md` file at the root of the `pwiz-ai` repository.